A pet supply retailer buys a smaller shop and imports its saved shopping assistant chats, which were produced under the shop's own account. In the same month, it moves other chats to a different Claude model. With the beta header `thinking-binding-controls-2026-08-01` sent, Claude API responses begin listing `thinking_dropped` entries in `input_transformations`, and an engineer wonders whether to trim the histories.

The `reason` on each entry explains the drop. `organization_binding_mismatch` means that another account produced the thinking block, so the API dropped it, which accounts for the imported chats. `model_binding_mismatch` means that the model handling the request can't read blocks from the model that produced the block. After such a model switch, the right action is to keep sending the whole conversation.

Neither reason is the retailer's to fix. Only `prefix_binding_mismatch` points to a change made by its code.